**Q: I learned never to pipe a body into `ant` and to use `<<<"$body"` everywhere. Does that still hold when I'm creating a vault credential?**

That case is the exception. A here-string can cause the shell to place the body in a temp file, which is unwanted when the body carries a secret. When a required field holds the secret, as `auth` does on the beta command `beta:vaults:credentials create`, pipe the captured body from `printf`:

```sh
printf '%s' "$body" | ant ...
```

Pipes are normally risky with Anthropic's `ant` CLI because it waits at most 10 ms for stdin and can send a request without the body. Here the secret field is required and comes in that body, so if `ant` misses the input, it stops and sends nothing.